**SDL2 errors with the Zoom Meeting SDK on Linux**

SDL2 errors have a conditional fix in the Meeting SDK Linux reference of the partner-built Zoom plugin (anthropics/knowledge-work-plugins). The packages are listed under the comment "If SDL2 errors occur", so they are meant for that situation. Ubuntu 22/23 gets three packages and CentOS 8/9 gets one:

```bash
# Ubuntu 22/23
apt-get install -y libegl-mesa0 libsdl2-dev g++-multilib

# CentOS 8/9
sudo yum install -y SDL2-devel
```